A developer is asked to build a weekly report with two halves: administrative changes to the agency's Claude setup, and the tools that Claude used for staff. She plans one script that pulls both halves from the server.

In Claude for Government, the server-side Compliance API supplies only the first half. It records identity and configuration events, but never tool calls or conversation content. Tool activity has to come from Claude Desktop. Its OpenTelemetry export, enabled by setting **Telemetry endpoint** on the Config page, sends tool-call metadata (tool name, connector, outcome, duration, and approval status) to the agency's own collector. Chat and Cowork sessions also write a local audit log with prompts, responses, tool inputs and results, and permission decisions, but the app doesn't send that log off the device. Her report needs the Compliance API and the collector.